**Can the bucket's key double as the workspace's key?**

It shouldn't. The encryption key created for your Google Cloud Storage bucket in Enterprise Frontier Safeguards (EFS, beta) customer-owned storage belongs to the bucket, and the workspace calls for a different one. A mistake here can't be reversed, because the attachment is permanent. The key attached to the workspace is called a customer-managed key.